`multiagent` is the multiagent orchestration configuration in the body of the beta Update Agent endpoint for Claude Managed Agents on Amazon Bedrock. A value sent here is a full replacement of the previous configuration. Omitting the field preserves what the agent has, and sending null clears it. Amazon Bedrock supports only the `coordinator` type, so a request with any other type fails with a 400 error. This body clears the configuration:

```json
{"multiagent": null}
```